**Q: Our tool has to download Files API files on several clouds. What stays the same across platforms and what do I need to make configurable?**

Download File (beta) has example requests for four platforms. In all four, the URL ends in `/v1/files/{file_id}/content` and the request sends `anthropic-version: 2026-10-21`. Make the base URL and the authentication configurable:

- Claude API: `api.anthropic.com`, with the API key as a bearer token.
- Claude Platform on AWS: `aws-external-anthropic.$AWS_REGION.api.aws`, with SigV4 signing plus `x-amz-security-token` and `anthropic-workspace-id` headers.
- Google Cloud (Anthropic managed): `claude.googleapis.com`, with project and workspace ID in the path and a gcloud access token as bearer token.
- Microsoft Foundry: `$ANTHROPIC_FOUNDRY_RESOURCE.services.ai.azure.com/anthropic`, with an `api-key` header.